**A marketplace that used to refresh has stopped**

In Claude Code, a plugin marketplace you registered earlier can stop refreshing after your organization tightens its rules. Having been added under the older, looser rules gives it no exemption, because every refresh is subject to the policy in force. The rules live in two managed settings, the `blockedMarketplaces` blocklist and the `strictKnownMarketplaces` allowlist. Your administrator is the person to ask about allowing the source.